**Q: My friend's company is on Team and she's making animations with Claude Motion. We're on Enterprise and I can't find it anywhere. Is Enterprise excluded?**

No, Enterprise plans can use it. Claude Motion, which turns your content into short animations, is offered in beta on both Team and Enterprise plans, but the default setting differs between them. Team plans have it switched on from the start, which explains why your friend already sees it. On Enterprise plans it stays off until an owner enables it in **Organization settings > Artifacts**. Ask an owner in your organization whether they have turned it on there.